**Q: I assumed Claude Code retried around every unsupported field, but our developers are seeing a `400` about `strict` on a tool. Why wasn't it removed?**

This rejection isn't one that Claude Code recovers from. When the upstream provider behind your LLM gateway rejects a beta tool schema field other than `defer_loading`, such as `strict`, the `400` reaches the developer. Your gateway log may first show the request arriving again without the tool search fields.

To stop Claude Code from sending such fields, have developers set this variable:

```
CLAUDE_CODE_DISABLE_EXPERIMENTAL_BETAS=1
```

Also check whether the gateway strips headers. Tool-related beta headers pair with fields like `strict`, and passing the body through without its header produces a `400` that names the field.